**Input rules for `axt-verify events FILE`**

`axt-verify events FILE` checks held events against the Access Transparency transparency log (beta). Rows of other activity types are skipped. Exit status `1` results when an event's `organization_uuid` differs from `--org`, so a parent organization splits a multi-child export and verifies each part separately:

```bash
axt-verify --org 25f6429a-3293-49bf-afed-cb312911554b events FILE
```

Status `1` also results when a leaf cannot be rebuilt, for example from a non-string documented field, a field name appearing twice, or a `type` that is missing or an unrecognized Access Transparency variant.